Who a lead should be, as opposed to which company employs them, is expressed through three Apollo person filters:

- Job titles → `person_titles`
- Seniority levels → `person_seniorities`
- Person locations → `person_locations`

The values come from the user's plain-English ideal customer profile (ICP). Filling these fields is part of the parsing step of the `/apollo:prospect` skill in the Apollo plugin for Claude Code and Cowork.